A reply from the Claude API arrives in the Anthropic Java SDK as a `Message` made of content blocks, and a console program usually wants just the words. The approach is to stream the blocks, drop those that are not text, and print what is left. Note that `text()` appears twice: once on the content block to select text blocks, and once on the text block to read its string. The chain begins at `response.content().stream()`:

```java
Message response = client.messages().create(params);
response.content().stream()
    .flatMap(block -> block.text().stream())
    .forEach(textBlock -> System.out.println(textBlock.text()));
```